`disableWindowsBashCommandSplit` is a Claude Code setting for Windows machines. It stops Claude Code from splitting a long Bash command into multiple arguments on the Git Bash command line. Organizations set it to `true` when their endpoint security tools match text in process command lines, because such a tool can miss text in a split command, for example text that spans two arguments. The key belongs in managed settings (the settings an organization deploys) and requires Claude Code v2.1.319 or later. With the split turned off, a long command can be truncated.

```json managed-settings.json
{
  "disableWindowsBashCommandSplit": true
}
```